**Q: How much of my mailbox can Claude for Outlook see? Just the message on screen, or everything?**

That depends on Microsoft Graph consent. Without it, the Claude for Outlook add-in's own tools read the email or event you have open. With Microsoft Graph consent, those tools can read mail and calendar entries from anywhere in your own mailbox and calendar, and they can look up other people's free and busy times. The consent also matters for telemetry: if your organization has configured a custom OpenTelemetry collector, what Claude reads with a tool can reach that collector as tool output, so the consent widens what can appear there.